**My code sits on a cloud VM. I figured that means the terminal is my only option for Claude Code. Can the desktop app reach it?**

It can, through SSH sessions, which run Claude Code on a remote machine from the Claude desktop app. Add an SSH connection, then start a session from the **Code** tab in Claude Desktop and pick your remote machine. Any machine that you can log in to with `ssh` qualifies, such as a dev box or a cloud VM, and Claude runs on that machine. SSH sessions fit code that lives remotely and tasks that can keep running after you close your laptop. Running the Claude Code CLI directly on the VM remains an option.